Every accountant at a hotel group's head office gets stuck at the same point: they select "Log in" in Excel, a browser page opens, and it says "We couldn't verify your browser". Several have asked the help desk for a different browser.

Noor, the network administrator, makes the fix on the network. During sign-in to the Claude for Microsoft 365 add-in through the Enterprise Admin Console, this message means that the browser check on claude.ai couldn't finish. She allows these two entries on the office network:

```text
hcaptcha.com
*.hcaptcha.com
```

Both belong to the domains that console sign-in needs, along with `claude.ai`, `assets-proxy.anthropic.com`, `api.anthropic.com`, `challenges.cloudflare.com`, and the third-party platform domains. Once they are allowed, Noor asks the accountants to select "Try again" or to sign in again.